**Errors where the fix is deleting something**

*Automating recovery for fallback credit retries on Claude. Which token errors can I solve by trimming the request?*

Two errors in the fallback credit beta name a parameter to remove.

```text
fallback_credit_token: {fields} must be omitted from the retry to redeem the token
```

Here the refused request used settings that the fallback model doesn't accept. Delete the listed fields and resend with the same token.

```text
fallback_credit_token: cannot be combined with `fallbacks`
```

This retry sets the `fallbacks` parameter, which can't accompany a token. Take `fallbacks` out.

Trim only what the error names. Other differences from the refused request, in a field, a message or a beta, trigger a mismatch error.